**Setting `allowedAdminConsoleOrgUUIDs`**

`allowedAdminConsoleOrgUUIDs` takes an array of organization IDs in a computer's managed settings for Claude Code 2.1.336 or later. It makes the computer follow the Enterprise Admin Console where developers need an API key. An admin first turns on sign-in from Claude Code. Next, the admin opens **Organization settings > Organization and access** and copies the **Organization ID**, not the **Parent organization ID**. The ID goes into the managed settings:

```json
{
  "allowedAdminConsoleOrgUUIDs": ["xxxxxxxx-xxxx-xxxx-xxxx-xxxxxxxxxxxx"]
}
```